**Two Console pages from Anthropic, everything else from you**

A customer who links their Claude organization to your OAuth app gets an approval page and a Linked platforms page in their Claude Console, and Anthropic provides nothing beyond those for your app. If they wonder about Claude usage that your app charged to them, or anything else concerning the app, you are the one who answers. Tell them how to reach you when you roll out Linked billing, which is the beta Claude Platform OAuth feature that creates these charges.